Getting a sourced answer about some office notes takes one user message with two content blocks: the notes and the question. This call uses the Anthropic Python SDK and `claude-opus-5-6`:

```python
client = anthropic.Anthropic()

response = client.messages.create(
    model="claude-opus-5-6",
    max_tokens=1024,
    messages=[
        {
            "role": "user",
            "content": [
                {
                    "type": "document",
                    "source": {
                        "type": "text",
                        "media_type": "text/plain",
                        "data": "The office opens at nine. It closes at five.",
                    },
                    "title": "Office Notes",
                    "context": "Written by the facilities team.",
                    "citations": {"enabled": True},
                },
                {"type": "text", "text": "When does the office open?"},
            ],
        }
    ],
)
print(response)
```

The first block is a plain text `document` block of the Messages API, with the citations feature enabled so that supporting passages come back with the answer.